English translations of regulatory databases from Taiwan (TFDA/CDE), Brazil (ANVISA), South Korea (MFDS), China (NMPA/CDE) and Japan (PMDA) are part of an extra set of 50+ databases. Searching that set is listed as something Enterprise accounts can do on top of the standard datasets. The claim comes from the Claude Marketplace listing for the Rhizome AI plugin, which says every database in the set is translated to English.